A team running a research agent and a coding agent on Claude Managed Agents (beta) can separate their consumption in two places. In the Claude Console, choosing **Agent** under **Group by** on the **Usage** page shows token usage for each one. Programmatically, the Usage and Cost Analytics API does it when grouped by `agent_id`. To go finer and see each session individually, group that API's results by `session_id`.